**`/big-bets` finished. How do I get Claude to do one of the jobs?**

Go to the cloud session where the run took place, because Claude posts the ranked results there when a `/big-bets` run finishes. Reply in that session with the number of the job you want, and Claude takes it on.

A second route exists if artifacts are available to you. Open the artifact linked from the results, click **Start** on a job, and then send the prepared message. Without artifacts, replying with the job's number works. The `/big-bets` command is a Claude Code feature in public beta on some plans.